**Q: "Projects (beta)" vs. "Public projects" in Claude Enterprise roles: what's the difference?**

They are two separate capabilities that a Claude Enterprise custom role can grant or restrict. Projects (beta) lets members use the new version of projects, where Claude coordinates work across threads. Public projects lets members share projects with everyone in your organization, so "public" here refers to your organization's members.

The first decides whether someone can use the new kind of project, and the second concerns organization-wide sharing. Note that the new version of projects is in beta and can't be shared. Both capabilities take effect through custom roles only for members whose role is set to "Custom."